**Subagents first, solo research as fallback**

To research many competitors in parallel, the preferred route is a subagent tool, with multiple subagents launched together when the tooling permits. If no subagent tool is present, Claude carries out the same research alone and produces the same findings files. How the work is divided stays open: category, threat level, data source or any split that fits the landscape will do. This is the approach laid out for the Research phase of asset-comps, a skill in Anthropic's anthropics/life-sciences repository.